A general counsel at a mid-sized manufacturer is tired of tracking lawsuits in one spreadsheet, supplier agreements in a shared drive, and outside counsel bills in email. She wants to know whether there is one place built for a company's own lawyers, and whether it works with Claude.

LawVu, which has a listing in the Claude marketplace, is aimed at this kind of team. It describes itself as the legal operating system for in-house corporate legal teams. By its own account, it brings six areas together in one unified platform: matter management, contract lifecycle management, spend, intake, documents, and a knowledge base. The listing's short tagline is "Operating system for in-house legal teams", and the page has an "Add to Claude" button for connecting the two.